"6.5 out of 10" is all the eval says about a pharmacy chain's shelf-label writer, which runs on the Claude API. Nobody can tell whether labels lose points for wrong product details, broken layout or wordiness.

A single blended rating like that is a holistic score. The better design uses atomic checks: each independent property of the output becomes its own metric, for example:

```
{correct, formatted, concise}
```

Separate metrics are more reproducible from run to run, they are easier to calibrate, and they are diagnostic, so a drop points at the property that got worse. If `formatted` falls while `correct` holds steady, the developer knows to look at layout.

When an LLM judge (a model that scores outputs) does the grading, prefer one judge call per property over a single call that rates everything together.